**Since Ralph Loop keeps Claude running on its own, I assume the `/ralph-loop` command file lists broad Bash access in its allowed tools. Correct?**

It doesn't. The frontmatter (the settings block at the top of the command file) for the Ralph Loop plugin's `/ralph-loop` command has a single entry under `allowed-tools`, and that entry names the plugin's setup script. These are the relevant lines of `plugins/ralph-loop/commands/ralph-loop.md` in Anthropic's `anthropics/claude-plugins-official` repository:

```yaml
allowed-tools: ["Bash(${CLAUDE_PLUGIN_ROOT}/scripts/setup-ralph-loop.sh:*)"]
hide-from-slash-command-tool: "true"
```

So the only tool listed is Bash for `setup-ralph-loop.sh`, the script that the command executes to initialize the loop. The same frontmatter also sets `hide-from-slash-command-tool` to the quoted value `"true"`.